**Which duration is a Managed Agents session's runtime priced on?**

Runtime cost for a session in Claude Managed Agents (beta) is priced on the total time during which one or more of its threads were in running status. A period with no running thread adds nothing to that total. The figure is cumulative and is expressed in seconds. To find it, open the `usage` object on the session returned by `POST /v1/sessions` (Create Session) and read `active_seconds`, written in full as `usage.active_seconds`. The field is optional in the response.